Resending after `schema_enforcement_failed` is a reasonable next step, since a new attempt can succeed. Claude Opus 5.6 and Claude Sonnet 5.6 report that `stop_reason` when structured output never matches its JSON schema. Two conditions apply to the resend on the Claude API: server tools can run again, and a request on a message thread goes out as a new thread. When the second attempt fails as well, compare the prompt with the schema and confirm that both ask for the same keys and values.